**Could retention delete a conversation while I'm reading it? And does it keep running if my laptop can't reach our config server?**

A session that is running or open on screen is safe for the moment: Claude Desktop on third-party (3P) skips it until a later pass. Automatic deletion works in the background, and it removes idle sessions whole.

As for the connection, the answer depends on how the device is configured. On a device that gets its configuration from a server, the app stops deleting idle sessions shortly after it loses contact with that server. The stop isn't instant, so a deletion can still happen just after contact is lost.